**Q: Experienced integrator here. As I read it, the build-connector skill in Anthropic's Small Business plugin won't write a custom integration even after it finds clean API docs. Is that really the rule?**

That is the rule. The skill's `discovery.md` treats a vendor's documented API as context on what's technically possible, "never a path to hand-build against." Claude is still told to look for the API and note things like auth, endpoints and limits, but those findings inform what it says to the business owner next. Unlike a native connector or Zapier match, finding an API doesn't end discovery. Whether or not one turns up, the search continues to the next section, which checks for a scheduled export such as an emailed report or CSV.